A small bakery chain's marketing lead posts on Threads every week and wants help from Claude in making sense of the numbers: which posts landed, whether followers are growing, and whether links get credit for traffic. She looks in the Claude marketplace for something built for that network.

The listing that matches is Threads Insights - Automations.app, a plugin made by Automations.app. It supplies Threads analytics skills for post and account insights, follower growth, audience breakdowns, link attribution, content testing, and organic performance reporting. Her three questions map onto post insights, follower growth and link attribution. To get it, she opens the plugin's page at claude.com/marketplace/plugins/threads-insights-automations-app and selects "Add to Claude", which opens in a new tab.